Usage statistics for Zoom team chat messages and message types, across all users, come from the Get chat metrics API, the only API under the classic OAuth scope `dashboard_im:read:admin`. For all users' CRC usage statistics the API is Get CRC port usage, and the narrow scope built around it is `dashboard_crc:read:admin`. Both pairings appear in the classic scope list bundled with the partner-built Zoom plugin for Claude in anthropics/knowledge-work-plugins.